A bug in a food-truck menu writer joins several stored values into one enormous string and sends it to `auth.claude.com`. Inès opens the logs expecting a readable explanation and finds none.

Overlong parameters skip the normal error format in Claude Platform OAuth, a Beta Service. Refusals usually arrive as JSON with `error` and `error_description`, but a parameter that's too long gets different treatment:

- **Revocation endpoint:** the refusal is a status-only `400`. Correct the request and don't retry it.
- **Pushed authorization request (PAR) and token endpoints:** the reply comes in another format, which might not be JSON.

That other format also appears at the PAR and token endpoints for an unknown `grant_type`, for rate limiting, and during an outage. Inès can't identify the cause from the format alone, so she should log the HTTP status and inspect the values she sent.